**Replacing the default place where agent tools execute**

Out of the box, a Claude Managed Agents agent runs its tools inside cloud sandboxes that Anthropic manages. If you want those tool calls, the files they touch and their outbound network traffic to live on machines you control, the location can change without moving the agent. Anthropic still runs the agent, and it still receives the input and output of every tool call. The beta feature that does this is the self-hosted sandbox, selected by creating an environment with `config={"type": "self_hosted"}` in the Python SDK.